**Creating and looking up organization invites from Go**

When a Go program needs a new invite for its organization, the request is POST /v1/organizations/invites with an `anthropic.OrganizationInviteNewParams` body, and the Anthropic Go SDK names it `client.Organization.Invites.New`. Looking up an existing invite requires just its ID and goes to GET /v1/organizations/invites/{invite_id}, which is `client.Organization.Invites.Get`. Whichever call is made, the invite comes back as `*anthropic.OrganizationInvite`.

```go
// body is an anthropic.OrganizationInviteNewParams
created, err := client.Organization.Invites.New(ctx, body)

invite, err := client.Organization.Invites.Get(ctx, inviteID)
```